Deciding which molecules to synthesize first, triaging ideas, and evaluating compounds are tasks that scientists can handle without leaving their existing workflow once predictions appear directly in conversation. The predictions in question concern absorption, distribution, metabolism, excretion, and toxicity (ADMET). This claim comes from the listing for the Inductive Bio plugin in the Claude marketplace.